**Availability of session retention in Claude Desktop**

Session retention, the feature that permanently deletes idle chat, Cowork and Code sessions from people's devices after an admin-chosen number of days, was already available when Anthropic published its changelog entry on Sep 10, 2026. The entry described it as "available now" for organizations that run Claude Desktop on third-party (3P). In that setup, Claude Desktop sends model inference through a provider that the organization configures.